**`resultType` on an MCP result**

`resultType` is a string field of the `Result` interface in the Model Context Protocol (MCP). It indicates the type of the result, which lets the client determine how to parse the result object. Servers implementing protocol version 2026-07-28 MUST include it. An exception exists for backward compatibility: a server on an earlier protocol version does not send `resultType`, and a client that receives such a result MUST treat the absent field as `"complete"`.